# Four Assumptions That Mislead a First Eval Hillclimb

Developers new to iterating a Claude app against an eval with `/claude-api hillclimb` often bring these assumptions.

**"A skill that scores well in the eval will work in the app."** That depends on the wiring. An eval that appends the skill or instruction file to the system prompt isolates content quality and says nothing about discovery. An eval that loads the file through the app's actual skill-discovery path additionally tests whether the model locates and uses it. Both designs are valid. The user decides which question to answer, and the runner must be set up to match that decision.

**"The model being scored has to analyze its own failures."** The reader of transcripts and proposer of changes can be a different model from the one under test. A stronger model in the diagnostic seat is often worth using, and it can be chosen freely unless the user objects.

**"Each round adds instructions."** A round's change can be code. When a worked example, a snippet or a concrete helper script would steer the model better than one more paragraph, that is what should be written. An agent that keeps producing malformed changelog entries might get one correct sample entry in its instruction file.

**"Someone has to approve each round."** Only one of three options works that way:

- *One round at a time* proposes, runs, reports and asks again, which suits a user who wants to steer each change.
- *N rounds* runs a number the user supplies, reports, and asks whether to go on.
- *Until plateau*, the recommended option, continues until progress flattens or a guardrail metric regresses outside noise, then reports.

The choice doubles as the check-in schedule. Between check-ins the loop proceeds autonomously.